Adoption turns minutes into the official record of a board's decisions and the primary evidence that the meeting's actions were authorized. Because of this, a user whose Role under `## Who's using this` in the plugin's CLAUDE.md is Non-lawyer is to be asked, "Have you reviewed this with an attorney?" An explicit yes is required before Claude may produce the adoption-ready version, although a version marked DRAFT for attorney review is permitted. This check is the consequential-action gate, Step 4.5 of board-minutes in the corporate-legal plugin of Anthropic's claude-for-legal repository.